The Claude Android app launched on July 16, 2024 with access to Claude 3.5 Sonnet. In announcing the app, Anthropic said it brought the power of Claude to Android users, "including our most powerful model, Claude 3.5 Sonnet." That description is Anthropic's own and reflects its model lineup on the launch date, when Claude 3.5 Sonnet held the top position.